**Q: The smaller Claude model has a lower per-token price, so it's always the cheaper choice in Claude Code, isn't it?**

Not always. Lydia Hallie's July 7, 2026 article on model and effort selection in Claude Code explains that harder, multi-step work changes the math. The smaller model has to grind toward the limit of its ability and burns iterations, while the larger model reaches the same quality bar in fewer steps. On tasks that genuinely stretch the smaller model, the larger one's total cost per task can therefore come out lower, even though you pay more per token.

Hallie considers a second point more important: the larger model can accomplish tasks the smaller one cannot, even at the highest effort settings.